The synthetic analyst note in the knowledge wiki example data of anthropics/claude-quickstarts, a demo document rather than real research, shows that EBITDA (earnings before interest, taxes, depreciation and amortization) can be defined in more than one way. It says that Consolidated EBITDA on the Credit Agreement definition permits addbacks beyond the company's own non-GAAP adjusted EBITDA, and lists transaction costs, changes in deferred revenue and other items management treats as non-recurring. For Squarespace's FY2023, the note estimates approximately $252M on the Credit Agreement definition and gives $235.4M as reported adjusted EBITDA.